Wen runs product research from a claude.ai project with one central conversation and several side discussions branching from it. After she copied her history into Claude Desktop on third-party (3P), that project was nowhere on the **Projects** page.

The app version is the first thing to check. The claude.ai import handles a project that has a main chat and threads only in Claude Desktop 20.24353.0 or later, and earlier versions don't import it. On a supported version it arrives as an ordinary project, with the main chat and each thread as a chat. Importing from claude.ai again creates no duplicates, though it restores imported chats and projects she has since deleted.

The export itself can also leave out such projects, for example those shared with other people. Wen should check that each project arrived and save what she needs from claude.ai herself.